# Three compile failures in Claude API Java SDK code, and their causes

## The first cache diagnostics request does not compile

**Symptom:** the build rejects `previousMessageId(null)` as an ambiguous call.

**Cause and fix:** cache diagnostics, a non-beta feature used through `client.messages()`, has no earlier message to point to on turn one, so the id is null. A bare `null` leaves the call ambiguous, and a `(String)` cast resolves it.

```java
// turn one
.diagnostics(DiagnosticsParam.builder().previousMessageId((String) null).build())
// afterwards
.diagnostics(DiagnosticsParam.builder().previousMessageId(previous.id()).build())
```

The block that is being cached is marked with `CacheControlEphemeral`.

## `cannot find symbol` on `.inputTokensTrigger(N)`

**Symptom:** a context editing strategy fails to build when its token threshold is set directly.

**Cause and fix:** the edit builder has no such shortcut. Build a `BetaInputTokensTrigger` as its own object and hand it to the builder of the edit. The edit is a `BetaClearToolUses20250919Edit` or a `BetaClearThinking20251015Edit`, and the feature as a whole is set with `.contextManagement(BetaContextManagementConfig.builder()...)`. Context editing is in beta, so the request goes through `client.beta().messages()`. Running `javap` on the edit and trigger classes shows the exact setter names.

## `cannot find symbol` on `toolUse.input()`

**Symptom:** code that handles a tool call cannot read its input.

**Cause and fix:** neither `ToolUseBlock` nor `ServerToolUseBlock`, the non-beta block types, defines `.input()`. Convert the value from `._input()` instead.

```java
record OrderLookup(String orderId) {}

OrderLookup args = toolUse._input().convert(OrderLookup.class);
```

The target class must be a record, as here, or carry `@JsonProperty` on its fields. Converting to `Map.class` also works. Code copied from a beta handler is one way to hit this failure, because `BetaToolUseBlock` does provide `.input(MyInput.class)`.